**Keep-alive pings in the Anthropic Java SDK**

Keep-alive pings are periodic signals that the Anthropic Java SDK sends to the Claude API so that a connection stays open. They address networks that might drop idle connections after some time, which can make a long request fail or time out without a response. The pings reduce the impact of such networks. They do not change the advice to use streaming for longer-running requests and to avoid a large `maxTokens` value on non-streaming calls.